**Q: Does the Diversion plugin for Claude Code have parts that run at set moments, like the start or end of a session?**

Yes. The Diversion plugin, which links Claude Code conversations to commits in Diversion and synced Git repositories, includes three components that each run at a specific point. SessionStart runs when a session starts. PostToolUse runs after a tool call. SessionEnd runs when a session ends.

Session recording is a setting of the plugin and is off by default. Enabling it means running `/plugin configure diversion@diversion`, turning on "Record sessions" and restarting Claude Code.